# Worked example: planning a six-file change in Claude Code

A developer wants Claude Code to rework how a service handles errors, and expects about six files to change. Anything beyond two or three files calls for a plan first, either by switching to Plan Mode or by asking for one directly.

**Setting the models.** She starts with the built-in setting that uses Opus while planning and Sonnet for execution:

```
/model opusplan
```

Writing the plan is where Opus's deeper reasoning is worth the most. Carrying out a good plan is mostly mechanical, and Sonnet does it at a fraction of the cost. Exact model versions change over time, and `/model` shows which ones her account has.

**Getting the plan.** The request for a plan reads:

```
Before changing anything, list the files you'll touch and what you'll do in each.
```

**Correcting it.** The list includes an old directory and the test files, neither of which she wants modified. She answers in ordinary English:

```
skip legacy/, and don't touch the tests yet
```

**Executing.** With the list fixed, she lets Claude proceed. The move from Opus to Sonnet leaves the conversation intact, so Sonnet sees everything Opus wrote, and she does not have to restate the plan.

**The arithmetic.** A plan costs a few hundred tokens. Had she skipped it and received a wrong 400-line diff, she would have paid thousands of tokens for that diff, thousands more for the regenerated one after reverting, and additional turns explaining what had gone wrong.